Berth assignments at a container port must go through one scheduling server. The developer's check passes any Claude action called `assign_berth`, and also any action that lists no address, on the theory that those are harmless.

Both shortcuts are unsafe under Inference hooks, a feature for Claude Enterprise organizations only. In a tool call frame, which seeks a verdict on Claude's tool calls, another tool can share a name or `tool_info.type`. A missing `origin` means unknown, not safe. The address is confirmed only when `origin` comes with `verified_origin` set to `true`, which happens only when Anthropic connects to the server itself. In Python:

```python
info = block["tool_info"]
trusted = (info.get("origin") == "https://mcp.port.example.com"
           and info.get("verified_origin") is True)
```

`origin` consists of the scheme, host and non-default port of the server's URL, and it can be a private or local address, `localhost` included. A `false` value signals only that Anthropic hasn't confirmed the origin.